**Q: We use Claude Code with telemetry switched off. Did 2.1.337 do anything for MCP tool reliability in long sessions?**

Yes, in two ways. First, Claude Code 2.1.337 improved MCP tool calls after compaction, the step that condenses a long conversation. The improvement applies on third-party providers, or when telemetry or feature flags are turned off, which includes your setup. In those sessions Claude now knows which tools it had loaded and can load them again.

Second, the release improved detection of streamed replies that were damaged on the way. The stated result is that fewer tool calls run on incomplete input. The changelog says fewer, not none, so the detection was improved without a claim that every damaged reply is caught.